**How to move an MCP server from session state to explicit handles**

SEP-2567 (Final, created 2026-03-11) removes sessions and the `Mcp-Session-Id` header from the Model Context Protocol (MCP). A server whose `add_item` tool worked on an implicit per-session cart needs another way to keep state across tool calls. The recommended replacement is an explicit state handle, an identifier that a creation tool returns and later tools accept as a parameter.

1. Add a creation tool that returns the identifier.

```jsonc
// → tools/call
{ "name": "create_basket", "arguments": {} }

// ← result
{ "content": [{ "type": "text", "text": "Created basket bsk_a1b2c3" }],
  "structuredContent": { "basket_id": "bsk_a1b2c3" } }
```

2. Make each tool that touches the state take the handle as an ordinary string argument.

```jsonc
// → tools/call
{ "name": "add_item",
  "arguments": { "basket_id": "bsk_a1b2c3", "sku": "shoes" } }

// ← result
{ "content": [{ "type": "text", "text": "Added shoes to bsk_a1b2c3 (1 item)" }] }

// → tools/call
{ "name": "checkout",
  "arguments": { "basket_id": "bsk_a1b2c3" } }
```

3. Decide how long the object lives and who can find it. An in-progress cart or a browser context is less persistent than a durable record, so give it a limited lifetime, limit its discoverability to the principal that created it, or do both.

4. Check authorization on every call. The server owns the cart, and the client holds only a name for it.

None of these steps adds a protocol extension: `basket_id` is a plain string field in `structuredContent` and a plain string argument afterward. Because SEP-2567 records the design as it was accepted, confirm binding requirements against the current MCP specification and its changelog.